**Q: In Chainguard's offering, who finds the bugs and who works out the fixes?**

The work is split in two. Mythos does the hunting: using Chainguard's harness, the setup that tests a running copy of the application, it looks for exploitable vulnerabilities in a live build of the customer's application. Chainguard then builds custom remediation recommendations, and it does so for the vulnerabilities that are reproducible. Those recommendations span the customer's first-party code and its open source dependencies. Chainguard's Claude Marketplace listing says the aim is to give teams "a path to secure code."